The `read` tool is a requirement for most sandbox resources in Claude Managed Agents on Amazon Bedrock. When a session is created with a resource of any type other than `memory_store`, the session's agent must have `read` enabled. If it does not, the create-session request is rejected with a 400 error.

```
POST /anthropic/v1/sessions
```

A resource of type `memory_store` is the one exception to this rule.